**How do I see every RBAC role my organization has through the Claude API?**

Call the List RBAC Roles endpoint, which belongs to the Claude API's organization endpoints. It is a GET request to this path:

```
GET /v1/organizations/rbac_roles
```

The request lists the RBAC Roles in the organization. Its path contains no role ID, because it addresses the collection of roles as a whole. The other two RBAC Roles endpoints, Get RBAC Role and List RBAC Role Permissions, extend this same path with an `{rbac_role_id}` segment to target one particular role.